**Four broad `Anthropic...Exception` classes in C#**

`AnthropicApiException` is the base exception class for Claude API errors in the Anthropic C# SDK, and it is caught last in a handler chain. `Anthropic4xxException` is a parent from which all 4xx exceptions inherit. `Anthropic5xxException` is thrown for a response with status 500 or higher. `AnthropicIOException`, with `IO` in capitals, represents a network failure. Like the SDK's per-status classes, each of these names starts with the `Anthropic` prefix.